**Skill version endpoints in the Claude API beta**

Skill versions in the Claude API beta sit under the skill that they belong to. On the `versions` collection, POST is Create Skill Version and GET is List Skill Versions. On a single `{version}`, GET is Get Skill Version and DELETE is Delete Skill Version. A fifth endpoint, Download Skill Version Content, returns that version's content as a zip archive.

```
POST   /v1/skills/{skill_id}/versions
GET    /v1/skills/{skill_id}/versions
GET    /v1/skills/{skill_id}/versions/{version}
DELETE /v1/skills/{skill_id}/versions/{version}
GET    /v1/skills/{skill_id}/versions/{version}/content
```